# Controlling Which Models Claude Code Uses: June 2026 Changes

A team that runs Claude Code has two model questions to settle: which models people may use, and what happens when the primary model cannot answer. Several releases in June 2026 dealt with these questions.

Claude Fable 5 arrived with Claude Code 2.1.170 on June 9, 2026. Anthropic introduced it as a Mythos-class model made safe for general use and said its capabilities exceeded those of any model the company had made generally available. Access required updating to version 2.1.170.

Three days later, version 2.1.175 (June 12, 2026) tightened the model allowlist, `availableModels`. It added a managed setting named `enforceAvailableModels`, which did two things when enabled. First, the allowlist also constrained the Default model, so a Default that would resolve to a disallowed model fell back to the first allowed model. Second, user settings and project settings could no longer widen a managed `availableModels` list.

Availability was the subject of version 2.1.166 (June 6, 2026). Its `fallbackModel` setting configured up to three fallback models, tried in order when the primary model was overloaded or unavailable. The same release extended the `--fallback-model` flag to interactive sessions.

A model policy is useful only if it takes effect. Before version 2.1.169 (June 8, 2026), an invalid entry in remote-managed settings caused the whole payload to be dropped silently. From that release, Claude Code applied the remaining valid policies and surfaced the validation error.

The installed version determines which of these changes are present:

```bash
claude --version
```